**Q: Our Mac launcher wraps Claude Code in a `sandbox-exec` profile, and shell commands in Claude Desktop Code sessions die with `sandbox_apply: Operation not permitted`. What did we miss?**

Claude Code's own sandbox is probably still on. When a corporate launcher on macOS starts Claude Code for Claude Desktop on 3P inside your organization's sandbox, turn the built-in one off in the device's Claude Code managed settings:

```json
"sandbox": { "enabled": false }
```

Weigh the consequences before you deploy it. With `sandbox.enabled` at `false`, your sandbox is the only thing confining shell commands. The setting also covers every Claude Code session on that device, so any session that starts without going through the launcher runs with no sandbox at all.